**Is Claude Code only useful for writing code? Most of my week goes to docs and build chores.**

No. Claude Code is an agentic assistant that runs in your terminal, where "agentic" means it takes actions through tools instead of only replying with text. Coding is what it excels at, but its reach covers anything you can do from the command line. That includes writing docs, running builds, searching files and researching topics, among other tasks. For a week like yours, you could ask Claude Code to draft a project's documentation or to run a build, and both requests fall within what it is meant to handle.